`PermissionPolicy` on `BetaManagedAgentsCustomToolParams` is the C# setting that decides whether a custom tool in Claude Managed Agents (beta) can be held for approval. A custom tool is one that the application defines and runs itself, sending the result back to the session. If the property is left unset, calls to that tool run without approval. The policy has to be the tool's own, set on the custom tool's definition.